A force push, a production deploy or migration, downloaded code piped directly into a shell, sensitive data sent to an external endpoint, and the irreversible destruction of files that predate the session are all moves that Claude Code is designed to stop during hands-off work. What stops them is the classifier, the separate reviewing model used by the Auto permission mode. Because these guardrails continue to evolve, what gets blocked or allowed may differ over time, and the current lists are worth checking.